## Helper-supplied credentials for MCP servers in Claude Code

An MCP server configured in Claude Code can have a `headersHelper`, a command that Claude Code runs to obtain request headers such as `Authorization`. When the helper supplies that header, Claude Code doesn't fall back to OAuth for the server. If the server replies to the connection with HTTP 401 or 403, the connection is reported as failed:

```text
Server rejected the Authorization header minted by the configured headersHelper (HTTP 401). Check that the helper command returns a valid credential for this MCP endpoint — OAuth fallback is disabled when the helper supplies Authorization.
```

Not every rejection is lasting. Each connection attempt runs the helper afresh, so a refusal caused by something transient, a token-rotation race for example, can clear on a retry that carries a new credential.

A persistent rejection calls for reproducing the helper under Claude Code's own conditions. Three of them matter: the directory Claude Code runs the command in, the environment variables Claude Code sets for it, and the credential variables Claude Code removes when the server comes from a project `.mcp.json`, a plugin, or a project agent file. Run under those conditions, the helper should print an `Authorization` value that the server's endpoint accepts. Once the helper or its credential source is repaired, open `/mcp`, select the server, and choose **Reconnect**.

Releases before v2.1.248 handled this case differently. Claude Code ran OAuth discovery even for a server whose helper provided `Authorization`, and the discovery step could end in `Incompatible auth server: does not support dynamic client registration`, with the rejected credential left unreported.